The Bedrock setup wizard is an interactive guide that Claude Code added in version 2.1.92, released April 4, 2026. A user opens it from the login screen by selecting "3rd-party platform". The wizard then leads through four parts of the setup: AWS authentication, region configuration, credential verification and model pinning.